An integrator at a payments startup signs each outgoing Claude request and attaches the signature as a custom header. His signing function returns `bytes`, and he passed the result straight in. The type checker complained for months, yet the call ran. After the upgrade from `0.x` to version 1 of the Anthropic Python SDK, the same line raises an error.

The SDK's type annotations never allowed `bytes` as header values; earlier versions just accepted them anyway. Version 1 rejects them, so he decodes the value first:

```python
# Before (worked despite the type error)
client.messages.create(..., extra_headers={"X-Signature": signature_bytes})

# After
client.messages.create(..., extra_headers={"X-Signature": signature_bytes.decode()})
```

Adding `.decode()` turns the signature into a string. He checks his other custom headers for `bytes` values and gives them the same treatment.